**The `mcpServers` key in Claude for Desktop**

`mcpServers` is the key in `claude_desktop_config.json`, Claude for Desktop's configuration file, under which Model Context Protocol (MCP) servers are added. Each server appears there by name. Claude for Desktop shows its MCP UI elements only when at least one server is properly configured. A single server called "weather" looks like this on macOS or Linux:

```json
{
  "mcpServers": {
    "weather": {
      "command": "/ABSOLUTE/PATH/TO/PARENT/FOLDER/weather/weather"
    }
  }
}
```